A small engineering firm has no device-management system, but it does run an internal server that hands each employee their own Claude settings. The administrator has been thinking of emailing long lists of values for people to type in by hand.

Claude Desktop on third-party (3P) has a shorter route. The firm's server is a bootstrap server: an HTTPS endpoint that the organization operates and that returns each user's configuration at sign-in. When an organization runs one but doesn't use MDM, the administrator can hand out a small configuration file holding only the bootstrap keys (`bootstrapUrl`, and optionally `bootstrapOidc` or request headers).

Each employee opens **Developer → Configure Third-Party Inference…** after enabling Developer Mode and loads the file with **Import configuration**. The remaining settings arrive from the bootstrap server once the employee signs in.